Passing an object such as `{ type, data }` between a Zoom App's main client and meeting instances takes a conversion at each end, since messages travel as JSON strings. The Zoom plugin's zoom-apps-sdk skill has the receiving instance parse `event.payload` inside an `onMessage` listener, as below. On the sending side, the matching step is `zoomSdk.postMessage({ payload: JSON.stringify({ type, data }) })`.

```javascript
zoomSdk.addEventListener('onMessage', (event) => {
  const { type, data } = JSON.parse(event.payload);
});
```